A veteran engineer with fifteen years of experience doubts that an AI model has anything to offer someone at her level, since she already knows her codebase well.

The Claude Platform case study on Palo Alto Networks lists benefits for experienced developers separately from those for new ones. At the cybersecurity company, Claude on Google Cloud acted as an always-available pair programmer, a partner working through code alongside the developer. It assisted with complex debugging and architectural decisions, and it provided instant feedback on code quality and performance optimization. The company's setup at the time used Claude 3.5 Sonnet in IDE (integrated development environment) code chat for complex tasks like architectural explanation and complex code generation, and Claude 3.5 Haiku for real-time code completion.